# The options of Claude Code's built-in guard

Claude Code includes a built-in guard, a policy mod that loads ahead of every mod a user installs. A mod is a plugin that runs code inside Claude Code and can allow or deny a tool call before a permission prompt appears. An administrator adjusts the guard with two options.

The first is `allowManagedModsOnly`. Left unset, it lets users' own mods run. Set to `true`, it limits hook execution to two groups: the organization's mods and the mods built into Claude Code. Every other mod is refused, whether a user installed it or pointed to it with `--plugin-dir`.

The second is `allowModsToOverrideDenyRules`, and it loosens where the first one tightens. While it is unset, deny rules take precedence over users' mods. Once it is `true`, a user's mod that approves tool calls can approve a call past most of the outcomes that otherwise stay in place by default, a `deny` rule among them.

Both options belong in managed settings, inside `pluginConfigs`:

```json
{
  "pluginConfigs": {
    "cc-plugin-sec-default@builtin": {
      "options": {
        "allowManagedModsOnly": true
      }
    }
  }
}
```

The key must be exactly `cc-plugin-sec-default@builtin`. A shorter id, `sec-default@builtin`, also names the guard in the `prependPlugins` setting, but `pluginConfigs` doesn't accept it.

Location matters as much as the key. Claude Code disregards these options in a user settings file, a project settings file, a local settings file, and a file passed with `--settings`. An entry in any of those places cannot switch an option on, and it cannot relax a value that the administrator set.